**Omitted versus `null` in `agent_with_overrides`: same thing?**

They have different effects. When you create a Claude Managed Agents (beta) session with an `agent_with_overrides` object, which adjusts the agent's configuration for that session only, every overridable field obeys three rules:

- An omitted field keeps whatever the referenced agent version has.
- A field given a value replaces the agent's value entirely.
- A field set to `null`, or to an empty array if it is a list, is cleared for the session.

Clearing works without exception for `system` and `skills`. The other three fields have limits, each enforced with a 400 error. `model` can never be cleared. `tools` can't be cleared while the session's effective `skills` is non-empty. `mcp_servers` can't be cleared while the effective `tools` holds an `mcp_toolset` referencing one of the agent's servers.